During a quarterly cleanup, the maintainer of a podcast show-notes generator lists every model the service calls. One nightly job still summarizes episode transcripts with Claude Opus 3, and she needs to know whether that job has a long-term problem.

It does need attention: Anthropic announced the deprecation of Claude Opus 3 on June 30, 2025. That date is the date of the deprecation announcement, so she should not record it as the day requests stopped working. The Model deprecations page of Claude Platform holds the details.

For planning a replacement, she can note that Claude Opus 4 and Claude Sonnet 4 had launched on May 22, 2025, about five weeks before the announcement. The Models overview page describes the Claude models she can test the summary job against.